Tom, a contractor, received an email about a Claude chat in which his client had sketched out a kitchen renovation. He forwarded it to his electrician, who reports that the link won't open.

This is how sharing a Claude chat with specific people works. Every invited person gets an email showing the sharer's name, the chat title and a link to the chat, and that link opens only for the email address the sharer entered. Forwarding the message passes along the link but not the access.

Tom can't fix it from his side. He needs to ask the client to add the electrician. The client opens the chat on claude.ai on the web, clicks "Share," enters the electrician's address under People with access and clicks "Send." The electrician then receives an invite of their own.